**Two threads in one webinar: Claude's models and Lovable's practice compared**

The Anthropic and Lovable webinar "Building for production ready use-cases: How Lovable scales with Claude" has a thread about the models and a thread about one customer's use of them.

| | Model thread | Customer thread |
|---|---|---|
| Subject | Claude Opus 4.1 and Sonnet's then-new 1M context window | Lovable, which Anthropic's webinar page describes as a leading app development platform |
| Claim on Anthropic's page | They provide unmatched performance for production coding tasks | Lovable's story includes measurable improvements in development velocity and code quality |

The model thread concerns capability. A context window is how much input a model can handle at one time, and Sonnet's 1M window was a recent addition when the page was written. The word "unmatched" is Anthropic's own assessment of Claude Opus 4.1 and that Sonnet window.

In the customer thread, Lovable shares what it was like to implement Claude in production for its users. It explains how it evaluates large language models (LLMs) and puts them into production to serve diverse user personas. It also covers which aspects of performance it measures and how it develops with Claude to give customers velocity and code quality.

The webinar's announced method is live coding demonstrations alongside detailed insights on customer usage and adoption. From these, viewers are meant to take away performance benchmarks and practical strategies for bringing Claude into their own development workflows.